**Q: A teammate says that changing only the model name on the Claude API can produce a 400 because of data retention. Is that real, and which models?**

A: It is real. Claude Opus 5.6 and Claude Fable 5.2 require 30-day data retention, and the Claude API answers with a 400 error when a configuration doesn't meet a model's retention requirements. Claude Sonnet 5.6, Claude Haiku 5.5, Claude Opus 5.5, Claude Sonnet 5.5 and Claude Haiku 4.5 don't carry that requirement. There is an exception: some organizations qualify to run Opus 5.6 and Fable 5.2 with zero data retention (ZDR) instead. Two groups should read the model-specific data retention requirements before switching to either model: anyone with a ZDR arrangement, and anyone who uses Claude through a cloud platform.